Where do the credentials go when a Claude Managed Agents agent needs GitHub? They go on the session, not on the agent. In the Python SDK, the first step describes what the agent can use: its model, the GitHub MCP server and the tools. That step is `client.beta.agents.create(...)`, and it takes no auth for the server. The second step supplies the vault holding the MCP credential and the repository to mount, and it is `client.beta.sessions.create`:

```python
session = client.beta.sessions.create(
    agent=agent.id,          # from client.beta.agents.create(...)
    environment_id=env_id,   # required for every session
    vault_ids=[vault_id],    # GitHub MCP OAuth credential
    resources=[{
        "type": "github_repository",
        "url": "https://github.com/owner/repo",
        "authorization_token": os.environ["GITHUB_TOKEN"],
    }],
)
```